For a dental clinic's phone-menu scripts, generated with the Claude API, the comparison loop always places the current prompt's script in slot A and the challenger's in slot B. A second model then picks the better one. Three challengers in a row have lost, and the developer wonders whether the slot is deciding.

It could be. This is pairwise grading by an LLM judge, and it is exposed to position bias: where a response appears can sway the verdict. With a fixed layout, slot and prompt are perfectly entangled.

There are two remedies. One is to randomise the A/B assignment for each case, and map the verdict back to the right prompt afterwards. The other is to score both orders, current-then-challenger and challenger-then-current, and average the two results. Either one stops a prompt from owning a slot for the whole run.